Someone who wants to move from a rough idea to a draft, revise that content in response to comments, and see a preview of the update inside a Claude chat will find those abilities described on the Claude marketplace. They are claimed by the Zoom Canvas listing, which attributes them to connecting Zoom Canvas to Claude and states that the preview appears right in the chat.